To learn where a customer's Claude API user profile stands in the Cyber Verification Program or in Enterprise Frontier Safeguards, send the request without any user-profiles beta header. The response then contains a `cyber` entry for the first program and an `efs` entry for the second, both inside the `programs` field. A response that shows `trust_grants` instead comes from a request using the `user-profiles-2026-09-04` beta header or an earlier one, and those headers leave `programs` out.